**If I lock down batches and uploads on a Zero Data Retention workspace, will my regular `POST /v1/messages` calls break? (Claude Platform on AWS)**

The lockdown leaves them alone. On Claude Platform on AWS, `POST /v1/messages` is authorized by the IAM action `CreateInference`. The lockdown for a Zero Data Retention (ZDR) workspace denies two other actions, `aws-external-anthropic:CreateBatchInference` and `aws-external-anthropic:CreateFile`, so synchronous inference stays available.

Available does not mean granted, though. A policy made only of Deny statements gives a principal no permissions, so a role that holds nothing but the lockdown cannot send messages either. The role needs a separate Allow policy that includes `aws-external-anthropic:CreateInference`, such as the AWS managed policy `AnthropicInferenceAccess`.